# Who reports a tool failure?

On the Claude API, the party that reports a tool error follows from where the tool runs.

A *server tool*, such as web search, runs without your code. Claude executes it internally and incorporates the results directly into its response, so no further user interaction is required. The same holds when it fails. If web search meets a network issue, the API places the error inside the tool's own result block, and your application sends no `is_error` result. Claude then, in most cases, moves to another approach or gives the user an explanation.

A *client tool* runs in your application, so your code reports its errors. It answers Claude's `tool_use` block with a `tool_result` block, putting the error message in `content` and setting `is_error` to `true`. This Python function builds such a block:

```python
def error_result(tool_use_id, message):
    return {
        "type": "tool_result",
        "tool_use_id": tool_use_id,
        "content": message,
        "is_error": True,
    }

block = error_result(
    "toolu_01A09q90qw90lq917835lq9",
    "ConnectionError: the weather service API is not available (HTTP 500)",
)
```

Two paths are open to Claude once that block arrives in a `user` message. It can tell the user what happened, for example: "I'm sorry, I was unable to retrieve the current weather because the weather service API is not available. Please try again later." It can also call the tool again.

The second path has a consequence for the loop. Each retry is a new `tool_use` block that your code has to answer, so the loop should limit the number of retries it permits.